A JSON-RPC object that is printed over multiple lines is not acceptable between a Model Context Protocol (MCP) client and the server it runs as a subprocess. The newline character is the delimiter that separates one message from the next, so line breaks inside a message are prohibited at the MUST NOT level. One line holds a single request, notification, or response. This is the framing rule of the MCP stdio transport in specification version 2026-07-28.